Marcus, who maintains a newsletter tool for a nonprofit, expected one finished article from his script and found several separate drafts in the return value. He is using `FlexibleOrchestrator`, the Python class in the Claude Cookbook's orchestrator-workers recipe, where a planning LLM defines subtasks and worker LLMs complete them.

The `process()` method ends with:

```python
return {
    "analysis": analysis,
    "worker_results": worker_results,
}
```

`analysis` is the orchestrator's explanation of the task. `worker_results` is a list in which every item is a dictionary with the keys `type`, `description` and `result`. The method prints and returns these outputs individually and makes no final LLM call to merge them. Marcus can read them like this:

```python
for item in results["worker_results"]:
    print(item["type"], item["result"])
```

That shape suits comparing styles side by side. A single combined article would require a merging step that he writes himself.